**Decision guide: where to report a problem with the MCP Registry**

This guide concerns the Official MCP Registry, also known as "The MCP Registry", which is the Model Context Protocol service at `https://registry.modelcontextprotocol.io`. It is distinct from a lowercase "MCP registry", the term for a third-party service that provides an MCP Registry API. First confirm that the problem is with the official service, then match it to one of three cases.

**The registry misbehaves or something stopped working.** Report the issue on GitHub at https://github.com/modelcontextprotocol/registry/issues. Bear in mind that the MCP Registry is currently in preview: until general availability, breaking changes or data resets may occur.

**A listed server is spam or malicious.** Two reports are needed, and one does not replace the other:

1. File an abuse report with the underlying package registry, for example NPM, PyPI or DockerHub.
2. Open a GitHub issue on the registry repo whose title begins with `Abuse report: `.

**The registry itself has a security vulnerability.** Follow the MCP community SECURITY.md at `https://github.com/modelcontextprotocol/.github/blob/main/SECURITY.md`.

The second and third cases both involve safety, and the deciding question is where the fault lies. A harmful server distributed through PyPI is a problem with a listed server, so it goes to PyPI and to an `Abuse report: ` issue. A flaw in the service at `https://registry.modelcontextprotocol.io` is a problem with the registry, so the community SECURITY.md process applies.